**Q: What actually happens inside the retrieval step of the Claude Cookbook's LangChain RAG agent? How many results does the agent get, and in what form?**

The search asks Pinecone for the top five matches and returns their text as a single string. In the tutorial "Claude RAG agents with LangChain v1" (March 14, 2024, Python, `pinecone-client` 3.1.0), the body of the `arxiv_search` tool has three steps:

```python
xq = embed.embed_query(query)
out = index.query(vector=xq, top_k=5, include_metadata=True)
results_str = "\n\n".join([x["metadata"]["text"] for x in out["matches"]])
```

First, `embed`, a LangChain `VoyageEmbeddings` object using `voyage-2`, turns the query string into a vector. Next, the Pinecone `index` is searched with `top_k=5`, and `include_metadata=True` brings back the metadata stored with each vector. Finally, the `text` field of every entry in `out["matches"]` is joined with blank lines between chunks, and the tool returns that string.